The Launch stage, as Anthropic defines it in "The Founder's Playbook: Building an AI-Native Startup," is when founders must turn early traction into a repeatable, sustainable growth engine. The guide says this takes more than making the product production-ready. Founders also have to harden the infrastructure underneath the product while simultaneously building an actual company around it.